A podcast-editing assistant trims its oldest messages once a session grows long. After hitting 400 errors from the Claude API on Claude Fable 5.2, its developer started throwing away the entire history at every trim, which left Claude unaware of edits discussed minutes earlier.

That reset discards more than necessary. Claude Fable 5.2 has preserved thinking, and after a client-side summary or cut, the thinking in a kept turn fails the API's prefix check because the messages it followed no longer exist. Either of two fixes works:

- Remove the thinking from the turns that are kept.
- Send `"drop_block"`, a choice that depends on the `thinking.block_binding` field and the `thinking-binding-controls-2026-08-01` beta in the `anthropic-beta` header.

In both cases Claude still reads the kept turn without its thinking, so the recent editing discussion remains in the conversation.